`path_prefix` and `depth` are the two ways to narrow `client.beta.memory_stores.memories.list` in the Claude API Python SDK. The prefix scopes the listing to part of a Managed Agents memory store (public beta, text files addressed by path), and `depth` bounds the tree walk. End the prefix with a slash: `"/notes/"` matches `/notes/a.md` and does not match `/notes_backup/old.md`.

```python
for m in client.beta.memory_stores.memories.list(store.id, path_prefix="/notes/"):
    print(m.path)
```